"The real playbook" is the gap between what a team signed and what its templates or stated positions say. To reach it, Claude pulls starting positions out of templates, pulls actual terms out of signed agreements, and computes where they differ. A final step searches for patterns by counterparty size and agreement type, on the observation that effective fallbacks often vary between vendor and customer paper or between enterprise and startup counterparties. This four-step method, and the observation behind the last step, come from the cold-start-interview skill of the commercial-legal plugin in Anthropic's claude-for-legal repository.